At a manufacturer with offices in several countries, document labels appear in different languages, and the records team sometimes renames them. The admin writing rules for the Claude for Office add-in worries that a rule tied to a label's name would break after the next rename.

The access-policies command of the claude-for-msft-365-install plugin has `access_policies` statements match a Microsoft Purview sensitivity label on its GUID, using the identifier type `mip_label_guid`. The reason is that the GUID is stable across renames and locales. An identifier looks like this:

```json
{ "type": "mip_label_guid", "equals": "<guid>" }
```

Collecting the GUIDs is therefore the first step of building a policy, done once for the organization's label taxonomy. An admin whose rules all match on a file path instead of a label can skip that step entirely.